**Q: A colleague told me the embeddable version of the Zoom Meeting SDK for Web handles breakout rooms and live transcription, not just audio and video. True? What else is covered?**

Your colleague is right, going by the Component View skill in the partner-built Zoom plugin (anthropics/knowledge-work-plugins). Component View is the name of that embeddable version, and the skill marks twelve features as supported in it:

- Audio/Video
- Screen Share
- Chat
- Virtual Background
- Breakout Rooms
- Cloud Recording
- Closed Captions
- Live Transcription
- Waiting Room
- Gallery View
- Reactions
- Raise Hand

The skill also cautions that some features from Client View, the full-page mode of the same SDK, may not be available in Component View.